**How to wind down an EFS storage stack and empty its Amazon S3 bucket**

A customer who holds its own S3 bucket for Enterprise Frontier Safeguards (EFS) ends Anthropic's access by deleting the CloudFormation stack that created the bucket. Deleting the stack does not clear the data, so the job has several steps.

1. **Read Anthropic's "Stop using your bucket" guidance.** Do this before changing anything.

2. **Identify the access being ended.** Anthropic reaches the bucket through IAM roles whose names contain RoleDigest, the 20-character value unique to the stack. Examples are `anthropic-efs-${RoleDigest}-ingest`, `-read`, `-maintenance`, `-media-erasure` and `-verify`.

3. **Delete the stack.** The bucket, its lifecycle rules, the KMS key and the retained data all remain. The bucket policy remains too, because its resource is declared this way:

   ```yaml
   RetentionBucketPolicy:
     Type: AWS::S3::BucketPolicy
     DeletionPolicy: RetainExceptOnCreate
     UpdateReplacePolicy: Retain
   ```

4. **Check the name of your cleanup role.** The surviving policy still denies `s3:*` to IAM roles named `anthropic-efs-*`. The only exception is a role in the same AWS account, with no path, that matches `anthropic-efs-${RoleDigest}-*`. A role called `anthropic-efs-cleanup` would be refused, so keep `anthropic-efs-` out of the name and path of any role of your own.

5. **Remove `NobodyHardDeletesSlabVersions` from the policy before emptying the bucket.** That statement denies `s3:DeleteObjectVersion` to every principal under `slab/*` and `safeguards-data/slab/*`. While it stands, no request can permanently delete a version in those folders, although the lifecycle rules continue to remove versions.

Step 5 applies only to winding down. While the bucket is in use with EFS, leave the bucket policy unedited.